`principal` is a field in the request that a self-hosted Claude Managed Agents server sends to your `oauth_exchange` assertion callback, the HTTP endpoint that you build for short-lived model gateway tokens. It identifies the caller that created the session. For a single sign-on caller, `issuer` holds that caller's `issuer_url`, and `subject` holds the caller's subject. For the server API key, the field has this value:

```json
{"issuer": "cma", "subject": "server"}
```